The `demo` folder in the Zoom plugin's Linux Meeting SDK guide holds the Zoom SDK files in fixed places. Headers from `h/` go to `demo/include/h/`. The `lib*.so` libraries and the `qt_libs` folder go to `demo/lib/zoom_meeting_sdk/`, and the translation JSON file goes to the `json/` subfolder there. A required symlink completes the setup.

```bash
cp -r h/* demo/include/h/
cp lib*.so demo/lib/zoom_meeting_sdk/
cp -r qt_libs demo/lib/zoom_meeting_sdk/
cp translation.json demo/lib/zoom_meeting_sdk/json/

# Create required symlink
cd demo/lib/zoom_meeting_sdk/
ln -s libmeetingsdk.so libmeetingsdk.so.1
```